Enterprise Frontier Safeguards, when a platform offers them to end customers, call for a step before user profiles are set up on Claude Platform: classify each offering. The same step applies to a platform that offers end customers zero data retention on certain models. A user profile is the record that lets Anthropic tell one end customer's Claude API requests apart from others, and the classification sets how many of these profiles the platform needs.